**Q: What's `setup_anndata` for, and what do I pass it?**

In scvi-tools, `setup_anndata()` registers your data for the model. The data preparation reference in the scvi-tools skill of Anthropic's Bio-Research plugin shows the basic call for the scVI model, where `layer` names the layer holding raw counts:

```python
scvi.model.SCVI.setup_anndata(
    adata,
    layer="counts"
)
```

When the data has batch information, add `batch_key`, whose value is the name of a column in `adata.obs`:

```python
scvi.model.SCVI.setup_anndata(
    adata,
    layer="counts",
    batch_key="batch"
)
```

In the second call, `"batch"` is the column that records each cell's batch. The reference counts a proper `setup_anndata()` call among its three key preparation requirements.